`approved_by_user` asks the user whether a tool call may proceed, and `call_tool` executes it; the developer supplies both for a Claude Managed Agents client in Python. In the reference custom tool loop they must be `async` functions, which the loop awaits. The simple streaming loop calls plain synchronous versions instead.

```python
async def approved_by_user(name, input):
    ...

async def call_tool(name, input):
    ...
```